# Decision guide: does the MCP connector fit this integration?

The MCP connector is a beta feature of Claude Platform. It suits a developer who wants Claude to use a remote Model Context Protocol (MCP) server from the Messages API and would rather not build an MCP client. Five questions settle whether it applies.

**Where does the server run?** It has to be publicly reachable over HTTP. Both Streamable HTTP and SSE transports are accepted. A local server that speaks STDIO cannot be attached directly, so the connector does not cover that setup as it stands.

**What do you need from the protocol?** If the answer is tool calls, proceed. Nothing else in the MCP specification is currently supported through the connector.

**Which product carries the workload?** On the Messages API, every request includes `mcp_servers` along with a matching `mcp_toolset` entry in `tools`. Managed Agents works another way. There you declare the MCP servers on the agent, and each session provides credentials by pointing to a vault, which means the agent definition contains no secrets.

**Which platform do you call?** The beta is offered on four:

- Claude API
- Claude Platform on AWS
- Claude Models on Google Cloud (Anthropic managed)
- Microsoft Foundry

**What are the retention terms?** Zero data retention (ZDR) does not extend to the MCP connector. Data from this feature is retained under the standard policy.

A public HTTP server that exposes tools, called from one of those four platforms with a supported model such as `claude-opus-5-6`, is the case the connector handles directly.